Filtering the Claude Compliance API feed (`GET /v1/compliance/activities`) for `claude_skill_*` types alone misses events for any skill that works as a plugin, because those events are logged under plugin types. Creating such a skill yields `claude_plugin_created`, and deleting it yields `claude_plugin_deleted`. A user turning it on or off produces `claude_plugin_enabled` or `claude_plugin_disabled`. A completed security scan of it appears as `claude_plugin_security_scan_completed` rather than `claude_skill_security_scan_completed`.